"How do I get the fonts, colors and layout out of a mockup without reading them off the screen, and then check my result against it?" A freelance developer, Hana, asked this while rebuilding a bakery's site from Figma mockups.

Her question matches the key features of the Figma plugin for Claude Code. The plugin extracts structured design data from Figma frames, namely layout, typography and colors. It fetches design variables and tokens, the named values stored in a design. It maps Figma components to an existing codebase via Code Connect, and it captures visual references for validation, which covers the checking half of her question. To begin with the palette, Hana can use one of the example prompts in the plugin's marketplace listing:

```
Extract the color variables from this design file
```